**The pointer that `OfSearchResult` expects**

`OfSearchResult`, a field of `anthropic.ContentBlockParamUnion` in the Anthropic Go SDK, takes a pointer to an `anthropic.SearchResultBlockParam`, so the literal is written with a leading `&`. Filling it produces a union value representing a Claude API `search_result` block, which carries text from the developer's own retrieval. That union value is then passed to `anthropic.NewUserMessage` as a content block.

```go
block := anthropic.ContentBlockParamUnion{
    OfSearchResult: &anthropic.SearchResultBlockParam{
        Source:    "https://docs.example.com/exports",
        Title:     "Exports",
        Content:   []anthropic.TextBlockParam{{Text: "Exports are available as CSV."}},
        Citations: anthropic.CitationsConfigParam{Enabled: anthropic.Bool(true)},
    },
}
msg := anthropic.NewUserMessage(block, anthropic.NewTextBlock("What format do exports use?"))
```